**Add or replace: the `failed` result for a stopped async call**

The `failed` result that ends an async tool call on the Claude API is usually added to `messages`. The exception is when no response from Claude follows the call's last result. Then the `failed` result replaces that block, and if the block was a progress update (a later result with `"status": "running"`), its output is copied into the new result so that it survives. The same message must also answer any `tool_use` block in the last response that lacks a result. For a wait call that the application is holding, the recommended answer is `A result arrived.`